# Conversation: planning a survey sorter on Claude Opus

Two engineers, Priya and Tomás, have thousands of free-text survey answers to sort.

**Tomás:** Our dashboard needs each answer filed under a category. Which Claude Platform feature handles that?

**Priya:** Structured outputs. They suit sorting content like customer feedback into categories that code can act on, since the classification arrives as JSON that matches a schema.

**Tomás:** One of our teams calls the Claude API and another works in Microsoft Foundry. Does that split cause trouble?

**Priya:** Structured outputs have stable status on both. The feature is also stable on Amazon Bedrock, Amazon Bedrock (bedrock-runtime) and Claude Platform on AWS. On Google Cloud it is stable for Claude Models on Google Cloud (Anthropic managed) and Claude Models on Google Cloud (Google managed). That makes seven platforms, and the feature as a whole is stable too.

**Tomás:** Our older jobs are pinned to `claude-opus-4-6`. Is that ID supported?

**Priya:** Yes. Among the Claude Opus 4 IDs, structured outputs support `claude-opus-4-8`, `claude-opus-4-7`, `claude-opus-4-6` and `claude-opus-4-5-20251101`.

**Tomás:** What about the Claude Opus 5 line?

**Priya:** Three more: `claude-opus-5-6`, `claude-opus-5-5` and `claude-opus-5`. Together that is seven Claude Opus models.

**Tomás:** Then the remaining work is deciding what each classification should contain.

**Priya:** A category is the minimum for the dashboard. We can also ask for a confidence score, tags and a sentiment, put all four in the schema, and have the dashboard code group the answers by those values.